`access_denied` and `server_error` are the two `error` values with which your authorization server ends Claude's request unsuccessfully in connector sign-up (signing in with Claude, a beta service on Claude Platform). Send `error=access_denied` when the person declines on your permission screen, or cancels after your sign-in request to `auth.claude.com` returned `access_denied`. Send `error=server_error` when that sign-in request failed for another reason and failed again on retry. Either redirect uses the `redirect_uri` and `state` from Claude's request.